To get documents, interview notes or observations into the log of an investigation that is already open, users of Anthropic's Employment Counsel plugin have a dedicated skill. That plugin handles in-house employment law work and is published as employment-legal in the GitHub repository anthropics/claude-for-legal. The skill that adds this data to the investigation log is run as `/employment-legal:investigation-add`.